# How to fill in the Tier Design section of an ELA plan

These steps follow the English language arts (ELA) rules of `k12-lesson-differentiation`, the skill in anthropics/k12-teacher-skills that turns one lesson into three tiers.

1. **Create one `table` block.** Use the columns Below (Group A), At (Group B) and Above (Group C). Three labeled paragraph stacks are not allowed.
2. **Fill Grounded in.** Below gets the prerequisite standard by code and gist, Above gets the forward standard by code and gist, and At gets "—".
3. **Fill Scaffolds / extension** with fragments of at most 25 words per cell.
4. **Write one specific Conferring move** prompt for each tier.
5. **Write Worksheet tasks last**, in at most 40 words per cell. Read that tier's final student material from top to bottom and name every printed task in order, including tier-only add-ons, the exit ticket, the "If you finish early" anchor task and the Reflect prompt. List the items without restating their text. Leave out anything unprinted, such as "on request" supports or an organizer the material dropped, and never copy a cell from another tier.
6. **Add one note-style `callout`** below the table for misconceptions or common errors. Give the pattern and a teacher prompt, using at most 2 sentences for each tier that needs one.
7. **For K–5 only, and only where it applies, add a second callout** with the foundational literacy flag. Its warning is that comprehension scaffolds will not close the gap for students who cannot read the text aloud fluently, because their prerequisite need is decoding/fluency intervention delivered separately. It treats read-aloud as an appropriate access bridge while that support is in place, and not as a substitute for it.